"Your own CA" doesn't mean your company CA. In this certificate option for a Claude Enterprise MCP tunnel, you create a certificate authority (CA) for this tunnel only, working in a new, empty directory. The CA key becomes part of the deployment, so it's readable by anyone who can read the namespace's Secrets on Kubernetes or the `data/` directory with Docker Compose. For that reason the company CA stays out of the deployment entirely, and the single-purpose CA is the one that the setup component receives.